A request for a Plugin's shares in the Claude Plugins API (`GET /v1/organizations/plugins/{plugin_id}/shares`, Claude Enterprise organizations only) works without a beta header, on one condition: it has to carry `anthropic-version`, for example `anthropic-version: 2026-10-21`. A client that does include the beta header is still accepted by this endpoint, List Plugin Shares. That optional header is written `anthropic-beta: ce-plugins-2026-09-01`.